**Running and stopping background agents**

An agent that should always run as a background task in Claude Code can be marked in its definition with `background: true`. Killing background agents got a keybinding, Ctrl+F, which asks for two presses as confirmation. Plugin authors who wanted to provide default configuration gained the ability to ship a `settings.json`. All three features were part of Claude Code version 2.1.49.